Writing sample code for a workshop on building study bots, an instructor faces attendees with accounts on many different clouds. The lesson on "successful call, no answer" needs a model that applies to everyone in the room.

The lesson's topic is classifier refusals in the Messages API, where a safety check declines a request and the response still has status 200. Four models are listed on every platform: Claude Opus 5.5, Claude Opus 5, Claude Sonnet 5.5 and Claude Haiku 5.5. That holds across Amazon Bedrock, Amazon Bedrock (bedrock-runtime), Claude Platform on AWS, Claude Models on Google Cloud and Microsoft Foundry under either hosting. An excerpt of a refused response:

```json
{
  "model": "claude-opus-5-5",
  "content": [],
  "stop_reason": "refusal"
}
```

Fallback resends the request to another model. On Claude Haiku 5.5, only client-side fallback and your own retry work, and a refusal has no fallback credit.